**I've used the Cowork message sweep for a while. The drafts are decent, but how do I get them closer to my style and review them faster?**

Two adjustments help. For style, put an example you like into the working folder, the notes folder you gave Claude access to in the Claude desktop app (such as Notes / Inbox-Sweeps). Claude matches the structure and voice of that example. For review, add this to your message sweep prompt in Claude Cowork:

```
flag anything you're not confident about
```

The flags point you to the spots to check first when you go over the draft.